**Where does the Bedrock endpoint come from in claude-code-base-action? Can I change it?**

The Claude Code Base Action (`anthropics/claude-code-base-action`) builds the Amazon Bedrock API endpoint URL for you from the `AWS_REGION` environment variable. With the region `us-west-2`, for example, the resulting address is `https://bedrock-runtime.us-west-2.amazonaws.com`. You can change it: set the `ANTHROPIC_BEDROCK_BASE_URL` environment variable, and its value overrides the automatically constructed endpoint. If you leave that variable unset, the URL derived from `AWS_REGION` is the one the action uses for Bedrock.